**Reviewing a pull request that gives Claude Haiku 4.5 a thinking budget larger than `max_tokens`. Typo, or can that be valid?**

Check whether the request uses interleaved thinking, which is thinking between tool calls. On Claude Haiku 4.5, that means manual extended thinking (`thinking: {"type": "enabled", "budget_tokens": N}`) plus the `interleaved-thinking-2025-05-14` beta header.

If the header is there, the numbers are valid. With interleaved thinking, the Claude API lets `budget_tokens` exceed `max_tokens`, because the budget spans every thinking block in one assistant turn, and a turn here is the whole tool-use loop. If the request doesn't interleave, flag it: `budget_tokens` must then be less than `max_tokens`, which leaves room for the response. In both cases, the budget is a target for thinking tokens, not a strict cap.